Giving instructions and prompts to AI agents, which then carry out the work, had replaced typing code for the engineers at one company, by its CEO's account in a Q&A with Anthropic. He also forecast that typing code is not something people will need to do for much longer, even though he personally loves doing it. The speaker was Scott Wu, and the company was Cognition, which develops the AI software engineer Devin.